Where do MCP credentials go after a migration from the Claude Agent SDK to Claude Managed Agents (beta)? They no longer sit beside the server configuration, as they did in the SDK's `mcp_servers` option (`mcpServers` in TypeScript). The agent carries the declaration of which MCP servers exist, and each session supplies what is needed to authenticate to them. The mechanism on the session is a vault.